When a file uploaded through the Claude API is not where you expected in the Claude Console, first establish which workspace the request ran in. Look up that workspace's name on the Workspaces page, then select it in the workspace picker on Files (`platform.claude.com/files`). Sessions, message batches and skills are found the same way. The ID that starts this search, which also shows whose usage, cost and rate limits the request counted toward, comes from the `anthropic-workspace-id` response header.